Dana maintains release tooling at a game studio. An old runbook mentions a deployment bot that a teammate retired months ago, but when she lists the organization's automation identities, the bot is nowhere in the output. She wonders whether the runbook has the name wrong.

The Claude API's List Service Accounts endpoint leaves archived service accounts out by default. Its optional boolean query parameter `include_archived` defaults to false, so a retired account that was archived shows up only when the request sets `include_archived=true`:

```bash
curl "https://api.anthropic.com/v1/organizations/service_accounts?include_archived=true" \
    -H 'anthropic-version: 2026-10-21' \
    -H "Authorization: Bearer $ANTHROPIC_API_KEY"
```

The Bearer credential must be an OAuth access token with the `org:admin` scope rather than an Admin API key, which the endpoint does not accept.